Local Falcon's plugin for Claude includes three tools for scans and their reports, which open the tool list on its Claude marketplace page:

```
listLocalFalconScanReports
getLocalFalconReport
runLocalFalconScan
```

Going by the names, `runLocalFalconScan` runs a scan, `listLocalFalconScanReports` lists scan reports, and `getLocalFalconReport` retrieves a report. They are part of the 37 tools that the Local Falcon listing says the plugin provides.